After cloning the Claude Cookbook's ElevenLabs voice assistant notebook, Marek, a robotics student, runs the early cells and hits an assertion error saying a key was not found. He had only set up his Anthropic credentials.

The notebook talks to two services, so it needs two keys: `ELEVENLABS_API_KEY` for speech and `ANTHROPIC_API_KEY` for Claude. Marek should copy `.env.example` to `.env` in the notebook's directory and put both actual keys in it. The Python code then loads the file and reads each value:

```python
import os
from dotenv import load_dotenv

load_dotenv()
ELEVENLABS_API_KEY = os.getenv("ELEVENLABS_API_KEY")
ANTHROPIC_API_KEY = os.getenv("ANTHROPIC_API_KEY")
```

The notebook asserts that neither value is `None` before it creates any client, which is why one missing key stops it with a message to copy `.env.example` to `.env`.